The finance lead at a furniture manufacturer watched staff numbers rise sharply last year. Before approving more hiring, she wants to know whether the company is getting more output for its larger payroll and how long newcomers take to get going.

The people-report skill, part of the human-resources plugin in Anthropic's knowledge-work-plugins repository, lists three productivity metrics. Revenue per employee relates income to the size of the workforce. Span of control efficiency looks at how many people report to each manager. Time to productivity for new hires addresses her question about newcomers. Productivity is one of the skill's four metric categories, alongside retention, diversity, and engagement. Span of control also appears in the skill's Org Health report type, together with management layers and team sizes, which she can request with:

```
/people-report org health
```